**Getting a 400 from memory store calls on Claude Models on Google Cloud (Anthropic managed). I send both betas I know of. Also, will the store work with our self-hosted sessions once that's fixed?**

The two betas explain the 400. On Claude Models on Google Cloud (Anthropic managed), a memory store call fails with that error when `managed-agents-2026-04-01` and `agent-memory-2026-07-22` arrive together. Drop the first and keep `agent-memory-2026-07-22`, the header this platform requires for memory stores, the beta Claude Managed Agents feature for memory that persists across sessions.

Fixing the header won't help your self-hosted sessions, though. On this platform, memory stores aren't supported for sessions on self-hosted environments. Claude Platform on AWS has matching limits on both points.